Where does data rest for a Claude Managed Agents session? The answer comes from the workspace, not from the agent's `inference_geo` pin, which covers only the geography serving model requests. Managed Agents respects the value configured in the Claude Console for storage at rest and endpoint processing, called workspace geo. Users of Claude Platform on AWS have no such value to configure, and their sessions get an effective workspace geo of `"us"`.